Site visits keep Nadia, a construction project coordinator, away from her desk most days. She wants to know whether the boards, spreadsheets, and dashboards her office makes in Claude will open on her phone, and whether any of them needs setup first.

Claude Whiteboards, Claude Sheets, and Claude Data work on web, desktop, and mobile, according to Anthropic's November 10, 2026 announcement. Whiteboards is a shared brainstorming board and Sheets is a spreadsheet Claude builds and edits with the user, both launched in beta. Claude Data is the renamed Claude Dashboards.

One of the three has a stated prerequisite: Claude Data needs a data connector, such as a warehouse or CRM. Nadia can use all three from her phone on site or her computer in the office, but the dashboards depend on having that connection to company data.